**Revocation requests after a `503` from the unlink endpoint**

A revocation request, sent to `auth.claude.com` with your app's client authentication, is the cleanup tool when `POST /v1/user_profiles/{id}/unlink` returns `503` in Linked billing (Claude Platform OAuth, beta). That status means the unlink might have ended just some connections. Send one revocation per `connection_id` stored before the failed request. This works at any time, ends the remainder, and spares any connection the customer made afterward. A `503` from the status check, `GET /v1/user_profiles/{id}`, needs only a retry with backoff.